Attacks that Anthropic has not yet seen are caught through user reports, so the company asks people to send issues via the feedback options. It also asks them to watch for unusual behavior: some sites hide instructions that override the user's own, and although classifiers offer a defense, an unexpected action is a reason to pause and review. Prompts shown ahead of financial, personal or work-critical actions deserve careful reading as well. These recommendations are for Claude in Chrome.